Someone who is not an Owner can still add an organization-wide Claude Code marketplace from GitHub Enterprise Server (GHES), provided they hold a Claude Enterprise custom role with **Libraries** set to **Can manage**. Owner or not, they also need a personal GitHub Enterprise account that is connected to Claude and can read the marketplace repository, and the organization's GitHub App has to be installed on that repository. With those in place, they pick the GHES instance as the marketplace's source in the claude.ai organization plugin settings. GHES support is limited to Team and Enterprise plans.